# Change request: three proposed additions to a support agent's environment

**Product:** Claude Managed Agents (beta), cloud environment, Python SDK.

**Current definition:**

```python
environment = client.beta.environments.create(
    name="support-agent",
    config={
        "type": "cloud",
        "networking": {
            "type": "limited",
            "allowed_hosts": ["help.example.com"],
        },
    },
)
```

The single host is the help center, which the agent reads through `web_fetch`.

**Request 1: add the order system's host.** Declined. The team's own application runs the order lookup, so the environment needs no entry for it.

**Request 2: connect the team's MCP server at `mcp.example.com`.** Approved, by adding that host to `allowed_hosts`. While `allow_mcp_servers` is off, a session whose MCP server host is unlisted is rejected at creation. A session update that changes `mcp_servers` (`mcpServers` in Java and PHP, `McpServers` in C#, `MCPServers` in Go) faces the same test. The team operates this server, which matters because a listed host is open to sandbox code as well.

**Request 3: set `allow_package_managers` to `true` so the agent can install one library mid-session.** Declined in this form. That value is required when the environment's `packages` setting (`Packages` in C# and Go) lists packages, and this environment lists none. For installs at run time, the setting stays `false` and only the needed registry host goes into `allowed_hosts`.

**Rollback note.** Removing either new host later tightens the environment, and sessions in progress can hold on to the earlier limits until they end. A rollback therefore has three steps: remove the host, stop the running sessions and start new ones.